The first draft of a quoting agent for machine shops saved each shop's token as bare text in `token.txt` inside the agent's sandbox. Its developer wants the proper format for a file holding that token.

With Linked billing, part of the Claude Platform OAuth beta, each linked customer has an OAuth access token that can bill only that customer. A sandbox keeps it in a JSON credentials file with exactly this body, shown in Python:

```python
body = {"type": "oauth_token", "access_token": token, "expires_at": expires_at}
```

The `type` value is the literal string `"oauth_token"`, `access_token` is the shop's token, and `expires_at` is its expiry time. The file is named for the profile, as `<profile>.json`. It goes in a directory called `credentials` under the config directory. That directory needs mode `0700`, and the file needs mode `0600`. Behavior can change during the beta.